Independent developers and early-stage founders have an event reserved just for them within Anthropic's Code with Claude series of developer events. It offers them stories from founders, deep-dives with builders, and laptops-open workshops that come from the Applied AI team at Anthropic. The name of this second event is Extended.